Checking a built page against its Figma mocks, debugging it live, and running automated tests are the jobs where pairing Claude's terminal work with a browser helps most. The workflow begins in the terminal, where Claude Code builds the project, and the result must be deployed to a URL reachable by Claude. Testing and verification then happen in the browser, where Claude can read DOM state, network requests, and errors in the console logs for itself. The browser half of this build-test-verify loop is the Claude in Chrome extension, offered on paid plans.